"Give Claude the right context" is a course on Claude Academy that is organized into four modules. They appear in this order: "Put a file in a request", "Answers that point to their sources", "Count, cache, and batch", and "Keep an agent inside its context window". After the fourth module, the course has one quiz, called the course quiz, which is listed at 10 minutes. A completion badge comes after the quiz as the final item.